**Letting a connector tool run unsupervised**

Trust in both the server and the specific tool is the condition for letting a connector tool in Claude run without supervision. Tools from a remote MCP server, connected as a custom connector, may read data, change it or delete it, so Claude's requests for tool approval should be read closely. Only when a person is confident in that server and that tool should they click "Allow always."